Retrieval Augmented Generation (RAG) is the technique that the Claude Cookbook's Text to SQL guide (published September 23, 2024) applies to large or complex databases. Text to SQL means turning a natural language question into a SQL query. With RAG, the application looks up the schema entries most relevant to the user's question and sends only those to Claude. The guide's Python notebook adopts it because putting the entire schema into each prompt becomes impractical as a database grows larger and more complex.